A robotics lab's simulation-debugging assistant was trialed on the Claude API with Claude Mythos Preview, relying on the API to summarize long tool-heavy sessions. Now it is moving to Claude Models on Google Cloud (Google managed), and an engineer copies the model choice over unchanged.

That choice needs revisiting. The summarizing is threshold compaction, a beta feature that condenses older context once input tokens reach a trigger. Claude Mythos Preview is listed for it on the Claude API, but not on Claude Models on Google Cloud (Google managed) or on Microsoft Foundry (hosted on Anthropic).

On those two platforms, through the Messages API, the supported models from these families are Claude Mythos 5.2, Claude Mythos 5.1 and Claude Mythos 5, plus Claude Fable 5.2, Claude Fable 5.1 and Claude Fable 5. The engineer can pick one of them and keep the `compact_20260112` edit.